Overnight, a weather data aggregator's agent stopped making progress. Claude had requested a command that sat waiting for input, and the Python wrapper around the shell waited along with it until morning.

The wrapper was a minimal `BashSession` class for the Claude API's bash tool (`bash_20250124`), the tool through which Claude asks the application to run shell commands. Such a class keeps one bash process alive and reads output until a unique marker line, the sentinel, shows up:

```python
for line in self.process.stdout:
    if sentinel in line:
        break
    output.append(line)
```

Nothing in this minimal design sets a deadline, and a hung command never prints its sentinel. A complete implementation also needs a timeout. When a command hangs, the timeout kills the shell and every process it started, and then restarts the session. Launching bash with `start_new_session=True` gives it a process group that the timeout can kill whole.